The model name and tool list for a choir's sheet-music cataloguer are copied into four different files, and they have started to disagree. Claude Managed Agents gives those settings one home. The agent object carries the `model`, `system` and `tools` configuration, and it is reusable and versioned. A minimal call in the TypeScript SDK passes `name`, `model` and `tools`:

```typescript
const agent = await client.beta.agents.create({
  name: "Sheet Music Cataloguer",
  model: "claude-opus-5-6",
  tools: [
    {
      type: "agent_toolset_20260401",
      default_config: { enabled: true, permission_policy: { type: "auto" } },
      configs: [
        { name: "web_fetch", enabled: false },
        { name: "web_search", enabled: false },
      ],
    },
  ],
});
```

The result includes `agent.id` and `agent.version`, which a session can name together as `{ type: "agent", id: agent.id, version: agent.version }`. Run this create call once in setup and store the ID. Under the `auto` permission policy a tool call can pause for approval, and unattended runs should answer `deny`.